A project with both a frontend and an API needs more than one server, and the preview feature in Claude Desktop's Code tab supports that from a single project. You describe each server as its own entry and give every entry a `name` that no other entry uses, such as `"web"` for one and `"api"` for the other. All of the entries go into the `configurations` array of `.claude/launch.json`.